**Our devices run Claude Desktop 5.11492.0. Is that enough to bring projects, artifacts and slide decks into the admin console organization?**

It covers projects and artifacts, but not decks. With automatic import on in the Enterprise Admin Console, Claude Desktop 5.11492.0 or later migrates projects along with their descriptions, folders, and sidebar pins. It also migrates live artifacts, which are interactive pages, with their earlier versions. Designs and slide decks need Claude Desktop 7.37095.0 or later.

Work that users previously imported is included too. Sessions they imported from a Claude Desktop export or from a folder migrate. The projects and scheduled tasks of an export migrate if the user imported it with **Import as my own**.